**Q: Our agent sessions pile up hundreds of thousands of tokens of history. Will Claude Opus 5 still obey the prompt and call tools properly that deep in?**

Yes, within its context window. Claude Opus 5's instruction following, tool calling and reasoning stay consistent throughout that window, so a long session is a workload it handles.

The context window, the amount of material the model can work with at once, is 1M tokens on Claude Opus 5. That figure is both the default and the maximum, so you begin with the full size and there is no larger window to move up to. A history of several hundred thousand tokens fits, and 1M tokens is the ceiling to plan your sessions around.